**After fixing my reserve workbook with Claude for Excel, do I need to write up everything again for Claude for Word?**

You don't. The Claude for Excel conversation carries over into Claude for Word. When you open the filing memo there, Claude already knows which formulas you fixed and which reserve movements need narrative, so you can skip re-explaining the reserve walk (the movement in reserves from the prior period). A short request is enough:

```text
draft the reserve adequacy section and the methodology disclosure
```

In Claude Academy's reserve review workflow, you take this step once you have signed off on the workbook. The carryover described here is from Excel to Word. The earlier move, from the review conversation into Claude for Excel, needs a pasted brief, because Claude for Excel starts its own conversation.